Marisol illustrates children's books and has started trying AI tools, but she has never put into words what makes an illustration hers. When an output feels wrong, she can only say that it is off.

The Claude Academy course "AI Fluency for Creative Work" has a lesson on Description and Discernment that addresses her problem. It includes a 9-minute video titled "Description and Discernment for Your Practice", in which creators examine their own creative practice. The video covers articulating what you do, how you do it, and how you work, and then using that articulation to create explicit standards to evaluate work against. A summary and a transcript accompany the video. After watching, Marisol can move to the lesson's exercise, the Practice Articulation Workbook, and write down her own practice.